**Q: What does the most mature form of AI governance look like in Anthropic's Zero Trust framework?**

A: The Advanced tier of Anthropic's "Zero Trust for AI agents" guide defines it as continuous policy enforcement with automated compliance checking. Five practices make it up: integrating policy checks into deployment pipelines, automatically detecting policy violations, establishing metrics for policy compliance and effectiveness, maintaining audit trails of governance decisions, and updating policies based on incident learnings. The guide describes Advanced as aspirational for most organizations, or as the baseline for organizations with high-risk deployments or stringent regulatory requirements.